Before rolling out a new assistant to his sales team, operations manager Kwame Asante wants a checklist of the kinds of workplace software it can draw on, so he can match each kind to what the company already uses. He is looking at the productivity plugin in anthropics/knowledge-work-plugins.

The plugin has six connector categories. Each has its own placeholder, a tilde-prefixed label that plugin files use to stand for whatever tool the user connects in that category:

- Chat: `~~chat`
- Email: `~~email`
- Calendar: `~~calendar`
- Knowledge base: `~~knowledge base`
- Project tracker: `~~project tracker`
- Office suite: `~~office suite`

Kwame's checklist needs six rows. Beside each one he can write the tool his team uses, and when he meets one of these placeholders in a plugin file he knows which row it refers to.